Luis, a shop owner, has found a service in Claude's Connectors Directory that he wants Claude to work with, but he has never signed up for it. Setting up its connector, the link that gives Claude access to the service, goes like this: he clicks the connector, reviews its description and capabilities, clicks "Connect" or "Install," follows the authentication prompts, and configures any settings or permissions. If the connector shows "No account needed," he can create his account with the service while connecting. Connecting lets Claude access and potentially modify data there, so he should trust the service first.

This works on Claude, Claude Desktop, and Claude for iOS and Android. Installing connectors on mobile is in beta, and Claude Desktop and web remain the primary path for custom connectors.